What a reviewer reads in an approval question is partly written by the website, because the tab's URL and the input of Claude's call can both include page text. When a `confirm` callable in the browser toolset (beta, Anthropic's Python and TypeScript SDKs) asks a person, it should first escape all characters outside printable ASCII in those two values. Python's standard library handles it through `ensure_ascii=True`:

```python
import json

def shown(value: object) -> str:
    return json.dumps(value, ensure_ascii=True, indent=2)
```